**Checking that a webhook server answers Zoom's URL validation**

A webhook server handles Zoom's URL validation as expected when it echoes the token it received and adds an encrypted one:

```json
{
  "plainToken": "test_token_123",
  "encryptedToken": "..."
}
```

To trigger that response by hand, the partner-built Zoom plugin's example sends a curl POST to `/webhook` with the header `Content-Type: application/json`. The body carries `"event": "endpoint.url_validation"`, a `plainToken` inside `payload` (here `test_token_123`) and an `event_ts` value. This imitates Zoom's CRC, short for Challenge-Response Check.